**Troubleshooting: an MCP server on the Claude Code denylist still loads**

**Symptom.** An administrator added a server to `deniedMcpServers`, the Claude Code setting that blocks matching MCP servers, and users can still connect to it.

**Cause 1: the server listens on a port the pattern doesn't cover.** Denylist entries treat ports exactly as allowlist entries do. With no port in the pattern, a fully written hostname matches the scheme's default port only (443 for `https`, 80 for `http`), whereas a hostname with a `*` in it matches all ports. The entry `https://staging.example.com/*` therefore leaves `https://staging.example.com:8443/api` unblocked. Use `https://staging.example.com:*/*` to block `https` on every port, or wildcard the scheme as well to block the host over any scheme and port:

```json
{
  "deniedMcpServers": [
    { "serverUrl": "*://staging.example.com:*/*" }
  ]
}
```

**Cause 2: the path differs in letter case.** Claude Code compares paths case-sensitively, so a pattern ending in `/API/*` doesn't match a URL whose path starts with `/api/`. The hostname isn't the culprit in this way: its case is ignored, and so is a trailing FQDN dot.

**Cause 3: a local server was started with a different command.** A `serverCommand` entry in the denylist blocks only the exact command it lists. The same stdio server loads normally once its configuration uses another command line.

**Lasting fix.** To control which servers run, move from blocking to allowing. Put every local server you accept in `allowedMcpServers` by command and every remote one by URL, then set `allowManagedMcpServersOnly: true` in the same managed settings source so users can't broaden the list from their own settings files.